The cold-start check in legal-builder-hub's `cold-start-interview` skill (Anthropic's anthropics/claude-for-legal repository) reads `~/.claude/plugins/config/claude-for-legal/legal-builder-hub/CLAUDE.md` and tells Claude to act on one of four states. If the file does not exist, the interview starts. If it contains `<!-- SETUP PAUSED AT: -->`, Claude greets the user and offers to resume from that point. With `[PLACEHOLDER]` markers and no pause comment, Claude offers to start fresh or resume where the placeholders begin. A fully populated file means skipping the interview unless `--redo` is given.